The DCF (discounted cash flow) Inputs tab in the initiating-coverage skill builds unlevered free cash flow row by row. It starts with EBIT (earnings before interest and taxes) and the tax rate to reach NOPAT (net operating profit after tax). It then adds D&A (depreciation and amortization), subtracts CapEx (capital expenditures) and subtracts the change in net working capital (NWC). The result is the UNLEVERED FCF row. This build is Step 7 of Task 2 in the skill, from the equity-research plugin in Anthropic's anthropics/financial-services GitHub repository.